On-call staff at a weather-report service are paged for every hiccup in their agent jobs, including ones that fix themselves. They want pages only for jobs that have really ended.

Claude Managed Agents webhooks (beta, on the Claude API and Claude Platform on AWS) keep these cases apart. `session.status_rescheduled` says a transient error occurred and the session is retrying automatically, so a log line is enough. `session.status_terminated` says the session ended, either through an unrecoverable error or because it was archived. Since archiving triggers it too, the handler should fetch the session with a `GET` call before paging anyone.

Two further session events also belong in the log, not the pager. `session.updated` reports changed properties such as the name or configuration, and `session.outcome_evaluation_ended` reports that outcome evaluation finished for a single iteration.